A successful upload of new Plugin files does not prove that members of a Claude Enterprise organization now receive them. A new version normally becomes the served version, but not when the served version has been pinned. Because the response holds only the version that was stored, confirming what is served takes a second step, which is reading the Plugin itself. This is how the Claude Plugins API's Create Plugin Version endpoint (`POST /v1/organizations/plugins/{plugin_id}/versions`) behaves.